**The clear confirmation didn't mention a comment. Does that mean nothing gets deleted?**

No. On the Security posture page in claude.ai, the confirmation text normally depends on which refusal message you received. If your organization cannot see the comment, the confirmation says nothing about it, yet clearing still deletes it permanently.

If a comment could not be loaded, the confirmation includes an extra sentence: "Clearing also deletes any comment that couldn't be loaded." For an accepted risk on an automatic or information-only control, it uses "reason" instead.

One exception has its own wording: an Accepted risk or Failed attestation on an automatic control, noted as not in effect because the control's check passes.